On Monday a product analyst had Claude sort thousands of feedback notes into themes. On Thursday her manager wants a follow-up cut, and she dreads rebuilding the whole analysis in a fresh chat.

If Monday's work was done through Rippit, a plugin on the Claude marketplace, she does not need to begin again. Rippit saves results as tables, and those tables persist across sessions. Claude can return to a saved table in a later session and continue from it. Because earlier results remain available, analysis done with Rippit builds over time instead of starting over in each chat. On Thursday the analyst can open a new conversation and ask Claude to go back to the themes table it created on Monday.